"Cannot find symbol", says the compiler, after a developer on a community-radio playlist tool guesses at imports for code that creates an assistant and starts a run. The culprit is `BetaManagedAgentsAgentParams`: the name suggests the agents package, but it belongs with sessions. The Java SDK splits these Claude Managed Agents beta classes across two packages. Classes that define an agent, including the model, the `auto` permission policy and the toolset and tool config params, come from `com.anthropic.models.beta.agents`. Classes used to start a session come from `com.anthropic.models.beta.sessions`:

```java
import com.anthropic.models.beta.agents.AgentCreateParams;
import com.anthropic.models.beta.agents.BetaManagedAgentsAgentToolset20260401Params;
import com.anthropic.models.beta.agents.BetaManagedAgentsAgentToolsetDefaultConfigParams;
import com.anthropic.models.beta.agents.BetaManagedAgentsAutoPolicy;
import com.anthropic.models.beta.agents.BetaManagedAgentsModel;
import com.anthropic.models.beta.agents.BetaManagedAgentsWebFetchToolConfigParams;
import com.anthropic.models.beta.agents.BetaManagedAgentsWebSearchToolConfigParams;
import com.anthropic.models.beta.sessions.BetaManagedAgentsAgentParams;
import com.anthropic.models.beta.sessions.BetaManagedAgentsSessionAsyncToolsEnabledParams;
import com.anthropic.models.beta.sessions.SessionCreateParams;
```

The `auto` policy additionally needs Java SDK 2.63.0 or later.